**One request to halt the agent and reassign it**

Halfway through a long code review, a user decides that a failing test matters more. In Claude Managed Agents (beta), the application doesn't need two API calls for this. It sends one list of events to the session: first something that stops the current work, then the replacement instruction. The stopping event is `user.interrupt`, and the instruction is an ordinary `user.message`. In Python:

```python
client.beta.sessions.events.send(
    session.id,
    events=[
        {"type": "user.interrupt"},
        {
            "type": "user.message",
            "content": [
                {"type": "text", "text": "Fix the failing test in test_utils.py first."},
            ],
        },
    ],
)
```